Ruby code that got no thinking from Opus 4.7 or Opus 4.8 by saying nothing about it behaves differently once pointed at Claude Opus 5. The same Claude API request now runs adaptive thinking, just as though `{ type: "adaptive" }` had been sent explicitly. What changed is the default that Claude Opus 5 applies when the `thinking:` argument is absent.